**Hi all! Our team compares dozens of dense, jargon-heavy agreements side by side. Would fixing a template for Claude's summaries help, or is that overkill?**

It helps. Claude can generate structured summaries that follow a predetermined format, meaning a layout you decide on in advance. When every summary has the same structure, legal professionals can quickly grasp the key points of each document and compare one agreement with another more easily.

The gain is greatest in your situation. Standardized summaries improve readability and overall comprehension especially when the originals contain complex legal language or technical jargon. For sublease agreements, for example, the format could give each summary the same headings for parties, property details, and term and rent.